**Conventions for a well-formed Claude Code plugin skill**

Bundled resources go in `references/`, `examples/` and `scripts/`, while the skill itself is defined in `SKILL.md` with YAML frontmatter. Content is layered by progressive disclosure, moving from metadata to SKILL.md to resources. The trigger description should be strong and name specific phrases, and the text uses third person and imperative/infinitive form. These conventions for skills in Claude Code plugins are what Anthropic's plugin-dev toolkit teaches through its skill-development skill.